An operations analyst at a marketing agency is tidying up after finished client campaigns. Her script takes service accounts out of old workspaces, and most requests come back 200, but a handful fail with 400. The failures all point at workspaces that were archived when their campaigns ended.

The endpoint she is calling, Remove Workspace From Service Account in the Claude API's beta organization API, returns HTTP 400 for archived workspaces. The path is `DELETE /v1/organizations/service_accounts/{service_account_id}/workspaces/{workspace_id}`, authenticated with an OAuth access token that has the `org:admin` scope; Admin API keys are not accepted.

These 400s should not be read as "already removed." That case returns 200, since removal is idempotent. Her script can leave archived workspaces out of its list or handle the 400 separately.